**Mapping corrected in Entra, but Claude emails unchanged**

An admin fixes the SCIM attribute mapping for Claude, sees an incremental sync run in Microsoft Entra ID, and finds the old emails still in place. Incremental syncs won't apply the change; only a full sync does. For Enterprise plans and Console organizations that provision through SCIM, the answer is to open the Provisioning overview page and click Restart provisioning. Once the cycle finishes, the provisioning logs should be checked to confirm the addresses were updated.